# Pre-merge checklist: sending session events under your own span (Anthropic C# SDK)

Use this list before merging C# code that sends a session event through the Anthropic SDK and should show up inside your service's OpenTelemetry trace. A span is one unit of traced work, and a tracer provider collects spans from the sources it lists.

```csharp
using Anthropic;
using System.Diagnostics;
using OpenTelemetry;
using OpenTelemetry.Trace;

using var tracerProvider = Sdk.CreateTracerProviderBuilder()
    .AddSource("com.anthropic.sdk.csharp*")
    .AddSource("MyService")
    .AddConsoleExporter()
    .Build();

AnthropicClient client = new();
var source = new ActivitySource("MyService");

using (source.StartActivity("summarize_issues"))
{
    // parameters holds a user.message event.
    await client.Beta.Sessions.Events.Send(session.ID, parameters);
}
```

1. **Provider first.** The builder chain ends in `.Build()` and is kept in a `using var` declaration. It runs earlier than the first call you want traced.
2. **An exporter is present.** `.AddConsoleExporter()` writes every span to the console.
3. **Both sources are listed.** `com.anthropic.sdk.csharp*` covers the SDK's spans, and `"MyService"` covers yours.
4. **The send is inside the braces.** `Events.Send`, reached through the SDK's `Beta` namespace, sits within the `StartActivity` block, and `parameters` carries a `user.message` event.
5. **The nesting is as expected.** `summarize_issues` is outermost, the SDK span is inside it, and the Claude API span is inside the SDK span.
6. **The linking method matches the client.** Wrapping the call in your span is the method for SDK calls. Any path that uses raw HTTP or a different client links differently: it injects the active span's trace context into the request headers.